Two divisions of a publishing house share one AWS account, and each has its own Anthropic organization. The audiobook division connected a bucket first. When the magazine division tries, **Test setup** fails with one check beginning "Another organization's External Storage", and its engineer assumes she must request a fresh AWS account.

She can keep the account. For customer-owned storage on Amazon S3 in Enterprise Frontier Safeguards (EFS, in beta), she first confirms that she deployed the file the Claude Console's **Connect storage** dialog gives for this particular bucket, then tests again.

If the test still fails, she moves to a new bucket name with a KMS key and IAM roles of its own, starting over at **Connect storage**. The same move applies when no other organization has used the AWS account. A new bucket that fails the same way goes to the Anthropic account team.